Moving a Messages API agent from the Google-managed Google Cloud offering to the Anthropic-hosted Microsoft Foundry does not change which models can think between tool calls. The two platforms, Claude Models on Google Cloud (Google managed) and Microsoft Foundry (hosted on Anthropic), have one interleaved thinking list: 17 Available models and two beta models. The beta pair is Claude Haiku 4.5 and Claude Opus 4.5, and both depend on the beta plus extended thinking, which is deprecated.